A gym's class-booking agent has three small tools, finishes in a few turns and does no calculation. Its developer feels behind for having adopted so few of the Claude API's cost-saving features.

Most cost levers are expected not to fit any given workload. The worked example in Anthropic's cookbook went the same way: tool schemas were too small for tool search, loops were too short for context editing or compaction, and there was no numeric work for code execution. The levers that came closest on cost each gave back a correct answer.

This is why a cost profile, showing where the spend actually goes, comes before any change. For the booking agent, tool search with `defer_loading` is overhead under roughly 10K schema tokens, and short loops leave little to clear. If the profile shows the same system prompt and tools re-billed on every call, prompt caching is the lever that fits.